A Sonnet 5.6 executor with an Opus 5.6 advisor is a supported setup for the advisor tool (beta) in the Claude Messages API. The executor, which carries out the task, goes in the top-level `model`. The advisor, which supplies guidance, goes in the tool definition. The relevant request fields are:

```json
{
  "model": "claude-sonnet-5-6",
  "tools": [
    {
      "type": "advisor_20260301",
      "name": "advisor",
      "model": "claude-opus-5-6"
    }
  ]
}
```

Reversing the two IDs breaks the request, since Claude Opus 5.6 as executor does not accept `claude-sonnet-5-6` as its advisor.